A founder with three employees hesitates to commit to one AI vendor, worried about trust and about losing weeks to setup. Tim Novikoff, founder of the elementary-school AI tutoring platform Super Teacher, explained his own decision in Anthropic's case study: "With Anthropic's strong reputation for AI safety and focus on delivering real value over hype, we decided to go all-in with them." He gave those reasons alongside his engineers' finding, from internal hackathons, that Claude consistently outperformed other models. On setup time, Novikoff noted that "getting started with Claude took us less than a day," a speed that impressed his team. That figure describes Super Teacher's own experience adopting Claude.